Oskar develops a small role-playing game and uses the Claude API to write lines for shopkeepers and guards. He notices that he has no deliberate control over how unpredictable the wording is, and he has been adding phrases like "be surprising" or "stay steady" to his prompt as a workaround.

The setting he is looking for is temperature. The temperature parameter controls the randomness of Claude's output generation. Instead of only rewording his instructions, Oskar can adjust temperature and compare the dialogue produced at different values until the amount of randomness suits each character. This description of temperature comes from the evaluation questions of the Claude Cookbook guide "Retrieval augmented generation", published July 2, 2024, and it reflects the Claude documentation of that date.